**Complete CLAUDE.md templates in claude-md-improver**

The templates reference of the claude-md-improver skill, part of Anthropic's claude-md-management plugin, provides four complete CLAUDE.md templates in addition to its templates for individual sections. They are titled Project Root (Minimal), Project Root (Comprehensive), Package/Module and Monorepo Root. Two of them are variants for a project's root, while the other two address packages or modules and the root of a monorepo.